**One workspace shows an "Ineligible" badge on the Enterprise Frontier Safeguards card, and a colleague says they can't find the card at all. Who do we ask?**

Those two situations have different next steps on Claude Platform on AWS, where Enterprise Frontier Safeguards is in beta.

For the **Ineligible** badge, start in the Claude Console itself. The badge has a tooltip that gives the reason and tells you what to do. One known reason is an existing workspace on **Legacy ZDR** (Legacy Zero Data Retention), which calls for a new workspace with the card selected at creation.

When the Claude Console hides the **Enterprise Frontier Safeguards** card, contact your Anthropic account team. Normally you select the card on the Data retention page after switching from **Organization** to the workspace.